**Q: Our customer sent a drawing with the note "like PN-4402-A but 10 mm longer". Which geometry path is that in claude-for-manufacturing, and is our existing CAD model at risk of being changed?**

That is `geometry_path` `B` on the intake form: a drawing, plus a different prior part whose CAD model is named as the starting point. At the design step of the `rfq-to-quote` skill, the prior model is opened, the changes are applied, and the result is saved as a new document. The prior model is never overwritten, so your existing one stays as it is. If the prior model is not available, `rfq-to-quote` runs the line as `C2`, the normal path where the part is built from the drawing, and says so.